**Q: I'm thinking of trying Anthropic's Ship Your First Managed Agent workshop this weekend. I assume I have to build the web UI first before I get to any agent work?**

No, the UI is already built. Ship Your First Managed Agent starts from a working Streamlit on-call dashboard for a fictional e-commerce stack. Its Metrics, Logs and Deploys pages run out of the box from mock data, so you can click through them as soon as the app starts. The missing piece is the agent. Every page has an SRE Agent panel, and at the start that panel says "agent offline". Bringing it online on Claude Managed Agents is the workshop itself.